The `.deleted` webhook types in Claude Managed Agents are `session.deleted`, `vault.deleted`, `vault_credential.deleted`, `agent.deleted`, `deployment.deleted`, `environment.deleted` and `memory_store.deleted`. Each reports that a resource was deleted, so no object is left to fetch. A handler treats the event itself as final. This departs from the usual pattern for these webhooks, in which the payload holds only the event type and resource IDs and the handler fetches the resource for its current state.